Four kinds of change can cause dependency drift in a Zoom Meeting SDK integration built on Electron. The Electron runtime may be upgraded, the Node ABI (application binary interface) may change, the compiler toolchain for native addons may change, or the Meeting SDK wrapper package may be updated. These four are listed under the heading "Drift vectors" on the Version Drift troubleshooting page of the partner-built Zoom plugin, part of the anthropics/knowledge-work-plugins repository on GitHub.